**Closing the terminal ends Claude's work on a pull request**

Close the terminal while Claude is following up on a pull request, and that follow-up is over. In Claude Code, the watch that `/ship` or `/steward` starts lasts only as long as the process running it. You can recover the conversation from your shell:

```
claude --continue
```

The restored session has the conversation and no watch. The reason shown in the `Stopped watching` line for this case is `a watch doesn't carry over when a session is resumed`.